# Customer-owned storage in Enterprise Frontier Safeguards

Enterprise Frontier Safeguards (EFS) is a beta offering from Anthropic. Customers use it under their agreement with Anthropic, such as the Internal use only terms, the Commercial Terms of Service, and the Service Specific Terms. One part of EFS is customer-owned storage, which places a workspace's data in a bucket inside the customer's own cloud account. That bucket is used in place of Anthropic-managed storage.

The bucket can receive three categories of data.

**Sealed Safety Data** holds prompts, responses, and model reasoning. It is encrypted in Anthropic's format.

**Transcripts** are readable. Each Transcript is a copy of a prompt and its response, provided so that the customer's team can read it.

**Safety Correspondence** is made up of Safety Cases, Safety Notices, and the Safety Case Responses that the customer writes. Prompts and responses never appear in this category. Reviewing the Safety Cases is the job of the customer's team.

Comparing the three by content makes them easier to tell apart. Prompts and responses show up twice, once in encrypted form in Sealed Safety Data and once in readable form in Transcripts. Model reasoning is listed among the contents of Sealed Safety Data. Safety Correspondence is the one category of the three that carries no prompts or responses at all.